Before halting a recurring agent in Claude Managed Agents (beta), decide whether it will ever be needed again. A scheduled deployment is the resource that creates a session on each cron firing. If it should come back later, for example after a holiday week, the reversible choice is `POST /v1/deployments/{deployment_id}/pause`. If it is being retired, `POST /v1/deployments/{deployment_id}/archive` halts the schedule too, but that state is final and the deployment can no longer be changed. These operations are named PauseDeployment and ArchiveDeployment.